**Reviewing how the agent organized a big job**

An engineer who wants to see the plan behind a large multi-agent job in Claude Managed Agents (beta) has one route to the program: asking the agent for it, since the code isn't otherwise visible. The same engineer won't find what each thread returned to that program, nor the tool calls the agent used to launch and manage it. These are the visibility limits of workflow runs.